**Q: If I set `allowedChannelPlugins` in Claude Code, do my plugins get added to Anthropic's default list?**

They don't get added; your list takes over. `allowedChannelPlugins` is the allowlist of channel plugins that may push messages, and when you set it, it replaces the default Anthropic allowlist. Include any plugin from the default list that you still want permitted.

The allowlist also depends on a second key. It requires `channelsEnabled: true`, the setting that allows channels for the organization:

```json
{
  "channelsEnabled": true
}
```

Both keys are managed-only. Claude Code reads them from the managed settings your organization deploys, and placing either one in a user or project settings file has no effect.